**Q: My report came back covered in reviewer comments and tracked changes, and one reviewer wants to know where my claims came from. Can Claude help inside Word?**

Yes, through Claude for Word, a sidebar in Microsoft Word that drafts, revises and restructures the document you have open. It helps you work through reviewer comments and tracked changes in place. For the sourcing question, it can pull context from sources you have connected and ground the text in them, so claims trace back to where they came from. When you start your next report, it can also turn an outline or rough notes into a structured first draft in your team's template.